**Permanently removing a chat with its messages and files**

Removing a whole chat through Anthropic's Compliance API takes one request, and that request also erases every message and every file associated with the chat. There is no way to reverse it, since the operation is destructive and permanent. The caller puts the chat's `claude_chat_id` in the path of the Delete chat endpoint:

```
DELETE /v1/compliance/apps/chats/{claude_chat_id}
```